**Disabled up-front thinking in our Claude FAQ bot. First words arrive no sooner. What did I miss?**

Check how the replies began before the change. Turning off only up-front thinking works on time to first visible output, the gap before a user sees anything, and it helps only when replies would otherwise open with a long think. If your bot's answers started with little or no thinking, there was no delay of that kind to remove. The setting can still cost quality even when it buys no time, so compare eval scores with it on and off. With no gain in first visible output, there's little reason to keep it enabled for this workload.